An executive assistant assembling briefing papers for her managing director opens a freshly generated company profile, looks for the list of senior executives and finds none. She suspects that something failed.

If the profile came from the Investment Banking / M&A version of S&P Global's tear-sheet skill, in the partner-built plugin in the GitHub repository anthropics/financial-services, the absence is deliberate. The skill's reference says: "Do not include a Management Team table." It gives two reasons. No S&P Global tool returns executive data, a point for which it cites the skill's Data Integrity Rule 10. The remaining place to get names would be the language model's training data, and the reference warns that management names from training data will be stale. The tear sheet therefore leaves the table out.